**Q: What does the email agent demo's server send right when a WebSocket client connects?**

It sends the initial templates for the UI State and Components System, in two separate messages. One covers UI state templates, the definitions of each state's data structure and initial value. The other covers component templates.

```typescript
{
  type: 'ui_state_templates',
  templates: UIStateTemplate[]
}

{
  type: 'component_templates',
  templates: ComponentTemplate[]
}
```

Both messages put their payload in a field named `templates`, so check `type` to tell them apart: `ui_state_templates` carries an array of `UIStateTemplate`, and `component_templates` carries an array of `ComponentTemplate`. This applies to the TypeScript email agent demo in the anthropics/claude-agent-sdk-demos repository.